**A pairing session: moving a translation job to Claude API streaming**

Priya and Tomás were working on a Python job that sends a long chapter to `claude-opus-5-6` for translation. Its non-streaming `client.messages.create()` call had a large `max_tokens` and raised `ValueError`.

**Tomás:** Why would the SDK reject this?

**Priya:** It estimated more than about 10 minutes. Idle connections drop, so the Python SDK refuses non-streaming requests that long.

**Tomás:** What gets us past the guard?

**Priya:** We can pass `stream=True`, move to `messages.stream()`, or override `timeout` explicitly. Each of the three suppresses it.

**Tomás:** We only save the finished translation. Streaming sounds like extra work.

**Priya:** Defaulting to streaming is the best practice for that case too. We call `.get_final_message()` on the stream, receive the complete response, and gain timeout protection without touching individual events.

**Tomás:** Could I still watch the text while testing, and see the token count?

Priya showed the pattern with a short prompt:

```python
with client.messages.stream(
    model="claude-opus-5-6",
    max_tokens=64000,
    messages=[{"role": "user", "content": "Hello"}]
) as stream:
    for text in stream.text_stream:
        print(text, end="", flush=True)

    final_message = stream.get_final_message()
    print(final_message.usage.output_tokens)
```

**Priya:** The loop over `text_stream` gives live output. After it, still inside the `with` block, we fetch the final message and read `usage.output_tokens`. For the unattended job we can drop the loop and keep the `get_final_message()` call.

**Tomás:** Why the helper and not `stream=True`?

**Priya:** `messages.create()` with `stream=True` gives only raw events and accumulates no final message. It uses less memory, but we want the assembled result.